**Our Console admin enabled fast mode for Claude Code, so I figured we were done. But Opus 5 still feels like normal speed. What did we miss?**

Enabling the setting isn't the only step for that model. A Claude Console organization that wants fast mode with Claude Opus 5 must also have fast mode access provisioned. Fast mode is the higher-priced, lower-latency configuration you toggle with `/fast`, and on Opus 5 it is in research preview.

Until the access is provisioned, your Opus 5 fast mode requests hit the fast mode rate limit, and they fall back to standard speed. That explains the symptom: you still get responses, but without the speedup. The admin setting at **Capabilities > Claude Code** and provisioned access are separate requirements, and Console organizations on Opus 5 need both.